The "Read the help article" link on Aisha's analytics dashboard opens a new tab in any browser, yet does nothing when the dashboard is displayed inside Claude.

Her dashboard is a website embedded in an MCP App, loaded in an `<iframe>` inside the view, the rendered instance of the app's UI in Claude. An embedded site inherits the sandbox of the view around it, and the browser treats it as a third-party frame. As a result, `window.open()` calls and `target="_blank"` links don't open.

The link has to travel through the view in two steps. First, the dashboard posts a message to the view. Second, the view's script verifies `event.origin` on that message, and only then sends `ui/open-link`. Aisha replaces each new-tab link with a handler that posts this message.